**From a Console entry to a working MCP tunnel**

An MCP tunnel on Claude Platform (research preview) routes traffic to MCP servers that run in your private network. Clicking **Create tunnel** in the Claude Console provisions the tunnel and assigns it a domain, but no traffic moves yet. Two more conditions have to be met.

The first is a running tunnel stack. The stack is the software you operate inside your own network, and it has to dial in with the tunnel token. It can be deployed with Docker Compose, which runs it on a single host, or with Helm, which runs it on a Kubernetes cluster. Either one supports the programmatic-access flow, in which the stack fetches the token and registers a CA certificate itself, and the manual flow, in which you do those jobs by hand.

The second is an active CA certificate. Anthropic verifies the inner TLS connection to your proxy against the CA certificates registered on the tunnel, so a tunnel with no active certificate cannot accept connections. Certificates are managed in the **Certificates** section of the tunnel's detail page. After one is added, the list shows its fingerprint and expiry, and the slot count on the section header increments.

The certificate condition also affects people who build agents. In the **Create session** dialog box for Claude Managed Agents, tunnels sit at the top of the **Select a server** dropdown menu, which lists only tunnels that have an active CA certificate and belong to the workspace currently selected. A tunnel absent from that menu fails one of those two tests.